**Q: Can I narrow where Claude's web fetch tool is allowed to pick up URLs, and do I need the newest version for that?**

Use the optional `url_sources` parameter. It works with `web_fetch_20250910`, `web_fetch_20260209`, `web_fetch_20260309` and `web_fetch_20260318`, so the basic version is enough.

Web fetch on the Claude API only retrieves URLs that appeared in an allowed source, and `url_sources` has one key per source: `user_input` for user messages, `client_tool_results` for client-side tool results, and `server_tool_results` for earlier web search or web fetch results. Each defaults to `{"type": "all"}`. You can switch any source off, or restrict tool results to particular tools.

This definition stops search and fetch results from supplying URLs:

```json
{
  "type": "web_fetch_20250910",
  "name": "web_fetch",
  "url_sources": {
    "server_tool_results": { "type": "none" }
  }
}
```